The `data/` directory is what you delete to remove a compromised MCP tunnel's stored credentials on a Docker Compose install for Claude Enterprise. Give the full path of the install's own directory, which protects other directories that are also named `data`:

```bash
sudo rm -r /path/to/mcp-tunnel/data
```

Replace `/path/to/mcp-tunnel` with the location of that install's deployment directory.